**A teammate's Ruby code for Claude Managed Agents has `system_:` with an underscore on the end. That's a typo for `system:`, right? I was about to clean it up.**

Leave it, since the underscore is intentional. Ruby already has `Kernel#system` and `Kernel#send`, and the Anthropic Ruby SDK avoids shadowing them by naming its own versions `system_:` and `send_(`, each with a trailing underscore. Use those forms throughout Managed Agents code in Ruby.

Here is `system_:` setting a new system prompt on an existing agent:

```ruby
updated_agent = client.beta.agents.update(
  agent.id,
  version: agent.version,
  system_: "You are a helpful coding agent. Always write tests."
)
```

The same keyword appears in `client.beta.agents.create`. When you port code from cURL or another language's SDK, check these two names in particular.